**What the system prompt and `<examples>` do for tool commentary**

The system prompt and `<examples>` in a prompt are two controls over the natural-language remarks that Claude makes when it uses tools through the Messages API. Each can guide both the style of those remarks and what they say. A system prompt can describe the desired voice, and `<examples>` can show samples of it. They guide the text without locking it down: Claude Opus 5.6, like other Claude models, might still phrase an explanation in several ways, so code should not depend on an exact format.